**Q: What are the possible statuses in Claude Desktop's migration status file, and what does each one tell me?**

Claude Desktop 4.16336.0 and later track the move from a cloud provider to Claude Enterprise in `history-import-status.json`. Each entry under `imports` has a `state` with one of four values:

- `complete`: every migration step that applies on this computer has run. `completedAt` records when Claude first found the entry complete.
- `in_progress`: some steps haven't run yet, and `pending` lists them.
- `nothing_to_copy`: Claude has nothing to migrate and doesn't run the steps left in `pending`. The `reason` field says why.
- `unknown`: Claude can't read its own record of the migration and stops it for this user. Ask your Anthropic account team.

Both `complete` and `nothing_to_copy` count as finished, although a finished entry can change later.